Every month an account manager does two tedious things. He copies background information from outside PowerPoint into his review deck, and he retypes the same multi-step request that explains how the review should be put together.

Claude for PowerPoint, the add-in that brings Claude into PowerPoint on Pro, Max, Team and Enterprise plans, supports a feature for each chore. Connectors pull external context into a deck, which covers the material that lives outside the presentation. Skills apply reusable task recipes, which covers the procedure he repeats each month. A quick way for him to choose: if Claude lacks information from elsewhere, a connector is the fit, and if he wants a task carried out by a recipe he can use again, a Skill is the fit.